**Which developability problems does Binder Gauntlet flag early for helical de novo designs?**

Section 2 of `backtests.md`, part of the Binder Gauntlet skill in Anthropic's anthropics/life-sciences repository, names three things to catch in round one. The first is a sequence with no tryptophan or tyrosine, which rules out an A280 measurement. The second is deamidation-prone Asn and Asp motifs in the interface. The third is alanine-rich stretches that read as hydrophobic on sequence scales. The same section gives a public reference panel of small-protein drugs with computed descriptor ranges, and the guide asks you to read your own validation dossier against those results.